Two managers at a hedge fund disagree. One wants to let Claude take over more of the monthly investor reporting right away, and the other asks how they would know it is ready.

Anthropic's guide "The AI Investment Firm" says that firms hand work to Claude in stages, and it gives a trigger for each move. A process advances to the next stage once the evals indicate that the agent's work has met the standard set by the owner. Evals are evaluations of the agent's work, and the guide has firms build them from the team's real work. For the two managers, this means the owner sets the standard for the reporting process, and the process takes its next step when the evals indicate that Claude's work has met it.